**`fallbacks:` on `$client->messages->create()`, right?**

Close, but it belongs on the beta call. Server-side refusal fallbacks, which name a model to fall back to when a request is refused, are a beta feature of the Claude API. In the PHP SDK you enable them through `$client->beta->messages->create()`, and you pass two named arguments together: `fallbacks: [['model' => 'claude-opus-4-8']]` and `betas: ['server-side-fallback-2026-07-01']`. Note the nesting: `fallbacks` is a list whose entry is an array with a `model` key.

```php
$message = $client->beta->messages->create(
    model: 'claude-fable-5-2',
    maxTokens: 16000,
    messages: [['role' => 'user', 'content' => 'Outline a migration plan.']],
    betas: ['server-side-fallback-2026-07-01'],
    fallbacks: [['model' => 'claude-opus-4-8']],
);
```

This route requires a provider with server-side fallback support.